Knowing when to begin each proposal takes counting back from the day it is due. After Claude has plotted grant options in chat on Claude.ai, the chart already holds those due dates, so the user can pick a group, such as the grants due in the next 90 days, and ask when to start each. Claude works backward from every submission date and delivers the result as a week-by-week schedule that the user can keep.